A coffee roaster's wholesale agent calls an order-management MCP server with both a signed agent token and an API key kept in a vault. When a call fails, the tool's error text repeats everything it received. The developer sees `[agent token removed]` where the token would be, and right beside it the API key, fully readable.

That is how self-hosted Claude Managed Agents behaves. The server replaces a simple echo of the agent token, the short-lived JWT that it signs to name the agent. It makes no such replacement for vault secrets: a secret stored in a vault stays in an MCP tool result even when the MCP server does nothing more than echo it.

The model reads tool results, and so can anyone who can read the session's events. The developer therefore changes the order server so that its errors stop quoting the credential.